Retention applies to any Claude request that a freshly created staff organization sends before its zero data retention setting has arrived. This matters when the Verification Portal builds that organization for the Enterprise Frontier Safeguards (EFS) beta and says that it will copy ZDR into it. Keep staff from sending traffic there until the copied setting, called Legacy zero data retention (Legacy ZDR), is turned on. Nothing changes in the meantime for the other organizations that the company has.